A Claude Agent SDK agent started deep inside a repository can still find skills, commands, and subagents defined higher up, since the SDK searches the working directory and each parent up to the repository root. CLAUDE.md and `.claude/rules/*.md` files are likewise found in the working directory and its parents, while hooks and project `settings.json` are taken from the working directory's own `.claude/` folder. All of this loading belongs to the `"project"` setting source, selected in TypeScript with `settingSources: ["project"]` and in Python with `setting_sources=["project"]`.